**Q: It's the end of the quarter and I've got a pile of goals and feedback to turn into write-ups for my team. A colleague said the Human Resources plugin for Claude can help draft those. Is she right?**

She is. Performance reviews are one of the uses named on the Human Resources plugin's listing in the Claude marketplace on claude.com. Its example prompt closely matches your situation: "Draft a performance review summary based on this quarter's goals and feedback." In that request, the output is a draft summary for a review, and the material it draws on is the quarter's goals together with the feedback. Performance reviews sit alongside recruiting, onboarding, compensation analysis and policy guidance among the people operations that the listing says the plugin streamlines.